**Q: New memory limit is in `docker-compose.yml` for self-hosted Claude Managed Agents. Can I apply it right now from my usual shell, with sessions still running?**

Hold off. Wait until sessions go idle and their sandboxes have stopped, or you can interrupt sessions and lose unsaved memories.

Your usual shell may also be the wrong place. Use a terminal with no `ANTHROPIC_`, `CMA_`, `SSL_CERT_`, or proxy variables set, and use the same `COMPOSE_FILE` value or `-f` options that started the stack. Then recreate the container:

```bash
docker compose up -d --force-recreate cma-server
```

Afterward, run `docker compose ps cma-server` and check that it shows `healthy`. If the goal was a larger event read limit, the startup log's `event read limit` line reports the value now in effect.